The head of a security operations center at a bank sees two demands arriving together. Her analysts must respond to attackers who now move with AI assistance, and she wants guidance on AI agents that addresses regulated industries such as hers.

Both topics are in Anthropic's guide "Zero Trust for AI agents." On the first, the guide explains how to run agentic security operations, which it calls Agentic SOAR, fast enough to contend with AI-accelerated attackers. Anthropic's case for that speed is its statement that frontier AI models are compressing the timeline between vulnerability and exploit from months to hours. On the second, the guide covers compliance alignment for regulated industries, including healthcare, finance, and government. Finance, the bank's own sector, is one of the three that Anthropic names.